**`crossSessionInbound` in Claude Code**

The `crossSessionInbound` setting affects what Claude Code does with messages that arrive from another of your sessions. Set it to `hold` and inbound messages are held instead of delivered. This matters for cost because a delivered cross-session message becomes a new turn when the receiving session sits idle, and Claude reads the full context for each one.